**Validate tool calls** extends Inference hooks (Claude Enterprise) from prompts to the tool calls in each of Claude's responses: they go to your AI security server, and they don't run until its verdict arrives. The switch is on by default, as is **Check prompts and tool calls**, which sends each prompt to the server. Two dependencies apply. While **Enforce verdicts** is off, tool call validation has no effect. While **Check prompts and tool calls** is off, the switch displays as off and is locked.